# Porting notes: moving a Java service to Claude Managed Agents on Amazon Bedrock

A Java team built its agent service by following the general Claude Managed Agents guides and now targets Amazon Bedrock, where the feature is in beta. Those guides describe the Claude API, so the team reviewed the Amazon Bedrock differences before changing code. Three items came out of that review.

**1. Resource accessors sit under `bedrock()`.** The Java SDK places the Amazon Bedrock resources in their own namespace:

| Resource | Java accessor |
| --- | --- |
| Agents | `client.beta().bedrock().agents()` |
| Sessions | `client.beta().bedrock().sessions()` |
| Memory stores | `client.beta().bedrock().memoryStores()` |

Go has the same extra level, as in `client.Beta.Bedrock.Agents`. C# and PHP have none: agents are `client.Beta.Agents` in C# and `$client->beta->agents` in PHP.

**2. Requests use Bedrock-specific parameter types.** The type for creating an agent in Java is `com.anthropic.models.beta.bedrock.agents.BedrockAgentCreateParams`. Each such type shows the fields of its request, so the team read it to learn what an agent on Amazon Bedrock accepts.

**3. A new agent must carry an execution identity.** Amazon Bedrock requires `executionIdentity` (the Java and PHP spelling of `execution_identity`; C# and Go write `ExecutionIdentity`). The field names the IAM role that the agent's sessions run as. A session that names another role runs as that role instead.

The third item affected the team's multiagent setup. The service has a coordinator that hands work to subagents, each defined with a role of its own. Inside the coordinator's session, those subagents run as the session's role, and the role on each subagent's own agent definition is not the one in effect.